At a small music venue, Aisha sends several kinds of email: weekly gig listings, ticket announcements and member updates. Each uses the same top banner, a big image, a ticket button and a footer, but she keeps copying these pieces between old emails and fixing them by hand. She would rather have a set of parts she can assemble.

That is the job of email-template-blocks, a skill in the Email Template Design – Automations.app plugin on the Claude marketplace. The listing describes it as designing portable HTML email template blocks and reusable modules for headers, heroes, buttons, feature rows, dividers and footer variants. Aisha's banner becomes a header block, the large image a hero, the ticket link a button and each gig a feature row, with dividers between them and a footer variant suited to each email type.